**How the lead-finder skill ranks prospects**

Anthropic's Small Business plugin, published in the anthropics/knowledge-work-plugins GitHub repository, includes a skill called lead-finder. Its scoring guide has Claude rate each prospective customer on three components, each from 0 to 10, and combine them this way:

```
score = (fit x 0.4) + (signal x 0.4) + (reachability x 0.2)
```

Fit is how closely a company matches the customer profile from `icp_method.md`. Signal is evidence that something is happening at the company right now. Reachability is how directly the business owner can get in front of the decision-maker. The resulting number decides the order in which the owner works through the list, and the guide regards that order as the main thing the list is for.

Fit and signal each carry 40%, and the equal weighting is deliberate. In the guide's words, "a good-fit company with nothing happening is a cold call, and cold calls are what the owner was already doing badly."

The fit component has five bands. A company that matches every profile criterion earns 9–10. One that meets the core criteria but is off on a single secondary dimension earns 7–8. A rating of 5–6 means the company is plausible but lacks something that matters, and 3–4 means it is adjacent, worth including only if its signal is strong. A company at 0–2 is not included.

There is also a floor on the score: anything below 4 stays off the list altogether. The guide's reason is that adding weak rows to reach a target count is the fastest way to make the ranking meaningless, "and the ranking is the product."